In Claude Academy's inherited-spreadsheet example, Claude identified logic that the author of a SaaS revenue model had not documented or fully explained. The formula `(Beginning + Ending)/2 * ARPU` (ARPU being average revenue per user) averaged customer counts because customers acquired mid-quarter generate partial revenue. Actual headcount in 2025 referenced the prior quarter's required number to model hiring delay; a comment mentioned the lag but not why it matters for forecasting. `MAX(Operating Income, 0)` prevented negative taxes on losses.